**`compact_20260112`: the edit that pairs with five tool runners**

`compact_20260112` turns on server-side compaction at a token threshold, and it is passed as an edit in the `context_management` parameter of a Claude API request. It works with the tool runner, the SDK helper that executes a tool-calling loop, in the Python, C#, Go, Java and PHP SDKs. Those runners do not accept the client-side `compaction_control` option; for Python, that holds in v1.0 and later. The edit fills that role, with the compaction handled on Anthropic's servers and not inside the SDK.